**`system=subagent_system` on subagent requests**

`system=subagent_system` gives each subagent its own system prompt, separate from the main loop's, in Anthropic's Python orchestration mode example for the Claude API. The text places the agent within a larger parallel fan-out with a single subtask. It asks for direct investigation, fact-checking with bash in place of guesses, exactly one closing call to `report_findings`, and findings without narration.

```python
subagent_system = (
    "You are one agent in a larger parallel fan-out, assigned a single subtask. "
    "Investigate it directly, using bash to check facts rather than guessing, and finish "
    "by calling report_findings exactly once. Return findings, not narration."
)
```